# Recipe: Collect Claude's Reasoning and Reply Into Separate Lists (Java)

**Use when** an application shows the answer in one pane and the reasoning in another. The example calls Claude Opus 5.6 through the Claude API Java SDK, with `client` as an `AnthropicClient`.

**Ingredient 1: a thinking config that returns text.** On Fable 5/5.1/5.2, Mythos 5/5.1/5.2, Opus 4.7+ and Sonnet 5+, the display setting defaults to omitted, which leaves thinking text empty. `Display.SUMMARIZED` opts in. The config object is handed straight to `.thinking(...)`, since the builder has an overload for `ThinkingConfigAdaptive` and needs no hand-written union wrapper.

```java
import com.anthropic.models.messages.Message;
import com.anthropic.models.messages.MessageCreateParams;
import com.anthropic.models.messages.ThinkingConfigAdaptive;

MessageCreateParams params = MessageCreateParams.builder()
    .model("claude-opus-5-6")
    .maxTokens(16000L)
    .thinking(ThinkingConfigAdaptive.builder()
        .display(ThinkingConfigAdaptive.Display.SUMMARIZED)
        .build())
    .addUserMessage("How many Fridays can a 31-day month contain?")
    .build();

Message response = client.messages().create(params);
```

**Ingredient 2: narrowing.** The response content is made of `ContentBlock` values, and each one is a single variant such as thinking or text. The accessors `.thinking()` and `.text()` return `Optional<T>`, so `flatMap` drops the blocks that do not match.

```java
var reasoning = response.content().stream()
    .flatMap(block -> block.thinking().stream())
    .map(t -> t.thinking())
    .toList();

var reply = response.content().stream()
    .flatMap(block -> block.text().stream())
    .map(t -> t.text())
    .toList();
```

**Variation.** The SDK also offers boolean-and-unwrap pairs such as `isThinking()` and `asThinking()`. Check with the first before calling the second, because `asThinking()` throws on a block of another variant.